Inside a fan-wiki summarizer sits a helper that guesses whether a pile of articles will fit in one request. It assumes three-quarters of a word per token, a ratio carried over from an older Claude model, and the service now runs on Claude Opus 4.7.

The helper is too optimistic. The tokenizer, which splits text into the tokens a model counts, changed with Claude Opus 4.7, the model that introduced the current one. On the current tokenizer, 1M tokens holds roughly 555k words, or about 2.5M Unicode characters. Models before Claude Opus 4.7 fit about 750k words in 1M tokens. A separate rule of thumb puts 200k tokens at roughly 150k words.

For Claude Opus 4.7's 1M-token context window, the helper should compare the articles against roughly 555k words or 2.5M characters, treating both as approximations.